Contextual embeddings alone are the recommendation of the Claude Cookbook guide "Enhancing RAG with contextual retrieval" (September 13, 2024) for high-volume, cost-sensitive use. The technique adds context to each chunk before embedding and delivers 92% Pass@10 (correct chunk in the top 10), which the guide calls the best performance-to-cost ratio for most production RAG systems. Hybrid search or reranking is worth adding when an extra 2-3 percentage points of precision justify more infrastructure or query costs.